**`projects`, `projectCreate` and `projectUpdate` in Linear**

`projects(filter, first)` lists projects in the Linear GraphQL API. Its filter type, `ProjectFilter`, supports `status`, `health`, `lead`, `members`, `accessibleTeams` and date fields. `projectCreate` makes a new project from the input shown below, and the mutation `projectUpdate(id, input)` changes an existing one. The linear-api skill reference in Anthropic's claude-tag-plugins repository lists all three operations.

```graphql
projects(filter, first)
projectCreate(input: {name, teamIds, description, statusId, leadId, memberIds, startDate, targetDate})
projectUpdate(id, input)
```